**Q: After `docker compose down` on our MCP tunnel the containers are gone. Are the keys gone too?**

They are still on disk. For MCP tunnels on Claude Platform (a research preview), a Docker Compose deployment stores its private keys and certificates in the `data/` directory, and removing them is a separate, final teardown step. Once the stack is stopped and the tunnel is archived in the Claude Console, run:

```bash
sudo rm -rf data
```

If you provisioned the tunnel with the programmatic flow, this command also removes the tunnel token, which sits at `data/tunnel-token`. With the manual flow the token was never in `data/`; it lives in your shell environment, so deleting the directory does not touch it.